**I assumed a Claude billing token impersonates the customer's admin who clicked approve. True?**

That's a misreading. In Claude Platform OAuth, a Beta Service that might not be suitable for production use, the access token of a `billing:attribution` connection authenticates as your own app's operator service account. It runs in your app's default workspace, the setting that the API names `connection_token_workspace_id`.

The customer's part is the bill: requests made with the token to `/v1/messages` and `/v1/chat/completions` are charged to that connection's customer. The token also has limited reach. It works only on the endpoints listed for calling Claude with a customer's access token, and every other endpoint refuses it.